To make a spreadsheet display `=SUM(A1:A10)` as plain text instead of running it, the value is written with a leading single quote, as `'=SUM(A1:A10)`. Any cell whose text came from a document, a tool result or a user paste gets this treatment, whereas Claude's own column headers and computed values need none. This is the formula injection defense prescribed by the Excel Output Spec of Anthropic's tabular-review skill in the corporate-legal plugin.